**Q: I'm building an MCP server that accepts task requests. Did the tasks proposal say anything about what I should log?**

Yes. SEP-1686 (Tasks), the Model Context Protocol proposal created on 2025-10-20, gives logging guidance to receivers, the side that receives a task-augmented request. For audit purposes, a receiver SHOULD log three kinds of events: task creation, task completion and task retrieval. It SHOULD also put the session or authentication context in those logs when that context is available.

SEP-1686 is a Final proposal kept as a historical record of the experimental tasks feature shipped in the `2025-11-25` specification. Later protocol changes aren't reflected in it, so the current MCP specification is the authority for today's requirements. The draft specification moves tasks into the `io.modelcontextprotocol/tasks` extension (SEP-2663).